To see who is behind an organization's connector request, a TypeScript program fetches the request's requesters from GET /v1/organizations/connector_requests/{directory_connector_id}/requesters. The path is keyed by the directory connector ID. Anthropic's TypeScript SDK wraps this endpoint in the `requesters` sub-resource of `connectorRequests`, inside the beta organization namespace, and types the result as `BetaConnectorRequestRequestersPageCursor`. The beta method to call on an SDK `client` is `client.beta.organization.connectorRequests.requesters.list`.

```ts
client.beta.organization.connectorRequests.requesters.list(directoryConnectorID, { ...params })
// -> BetaConnectorRequestRequestersPageCursor
```